Nadia, a backend developer, keeps asking Claude Code to start the same kind of review helper with the same instructions. A custom subagent fits this need: it is a Markdown file with YAML frontmatter on top and a system prompt below. Only two fields are required, `name` and `description`.

```markdown
---
name: code-reviewer
description: Reviews code for quality and best practices
---

You are a code reviewer. Give specific, actionable feedback.
```

The `description` tells Claude when to delegate. The `name` is a unique identifier of at most 256 characters, and hooks receive it as `agent_type`. She can save the file as `.claude/agents/review.md`, because the filename doesn't have to match the name. Her first idea, `team:reviewer`, is not allowed: the colon is reserved for plugin-scoped identifiers such as `my-plugin:reviewer`.